**Q: I administer Claude Code for a team and want only approved MCP servers. If I deploy an allowlist, is mine the only list that counts?**

To make it the only one, add a second key. `allowedMcpServers` allowlists which MCP (Model Context Protocol) servers users can add, and it can go in any settings file: user, project, local, or managed. Your deployed settings are therefore not the only place an allowlist can appear.

The key that settles this is `allowManagedMcpServersOnly`, which makes the managed MCP allowlist the only one that applies. It is managed-only, so it goes in the settings your organization deploys and not in a developer's `~/.claude/settings.json` or a project's `.claude/settings.json`. Deploy both keys together in managed settings.